**`DocumentMetadataResponse` in the Claude Compliance API**

`DocumentMetadataResponse` is the Claude Compliance API object for `GET /v1/compliance/apps/projects/documents/{document_id}/metadata`. It describes a project document through eight fields:

```
id: string
claude_project_id: string
created_at: string
filename: string
md5: string
mime_type: "text/plain"
size_bytes: number
user: object or null
```

The `claude_project_id` field names the project the document belongs to. The object holds metadata only and has no field for the document's text.